Chidi runs internal training at a retailer and is assembling a catalog of the Claude projects that teams have built, showing what each is called, what it is for, how it is prompted and where to open it. So far he has been copying the text by hand.

The Claude Compliance API supplies all four items in one call to "Get project details", `GET /v1/compliance/apps/projects/{project_id}`. The response has `name`, `description`, `instructions` (the project's custom instructions or prompt) and `href`, a URL for viewing the project in claude.ai:

```json
"name": "Q3 Product Launch",
"description": "Planning and research for the Q3 launch",
"instructions": "Focus on concise, actionable answers.",
"href": "https://claude.ai/project/3c9d2e1f-7a6b-4c58-9d3e-2f1a7b6c5d48"
```

The first three are strings. `href` can be null, so his catalog page should show the link only when a value is present.